Oksana has written a thorough header for her Claude Code slash command, but the body runs long, and a teammate editing it cannot tell why the steps are arranged as they are. She is looking for ways to explain things inside the body.

The `documentation-patterns.md` reference in the plugin-dev plugin's command-development skill (GitHub repository anthropics/claude-plugins-official) describes three in-line documentation patterns, each shown with HTML comments placed among the steps.

Commented sections divide a complex multi-step command into labeled parts, such as `<!-- SECTION 1: VALIDATION -->`. Inline explanations sit next to a step and say why it is there, as in `<!-- Test status ensures we don't deploy broken code -->`. Decision point documentation marks a pause for user input, as in `<!-- DECISION POINT: User confirms configuration -->`.

Oksana can label the stages, annotate the puzzling steps, and flag any place where the command waits for a reply.